**Text watermark and C2PA Content Credentials**

Anthropic's text watermark and C2PA Content Credentials are two ways that Claude output is marked. The watermark is carried by text that Claude Fable 5.1 and Claude Mythos 5.1 generate. Content Credentials are carried by supported image, video, and audio files that Claude produces through the code execution tool, when you retrieve those files through the Files API on the Claude API. Neither kind of marking requires changes to your requests or your response handling.